**When a triggered workflow leaves no review**

A pull request can trigger a review workflow and still receive no review. Check whether it is a draft, whether it is closed, and whether Claude has already commented on it. It may also be an automated or trivial change that Claude judged not to need reviewing. Each of these cases is skipped when the Claude Code GitHub Action runs the skill from the `code-review` plugin.